Non-developers moved further into automation and light prototyping, and the material they used was the documents and data already part of their daily work. That pattern, according to Anthropic's deployment guide, emerged in a pilot across teams that don't usually build software. The pilot paired Claude Cowork with Claude Enterprise, and the company that ran it was Thomson Reuters.